`/search` and `/digest` are the two commands of Enterprise Search, a plugin in Anthropic's knowledge-work-plugins repository. The first searches across all connected sources in one query. The second generates a daily or weekly digest of activity across all sources. When typed, each is prefixed with the plugin's name:

```
/enterprise-search:search what's the status of Project Aurora?
/enterprise-search:digest --daily
```